**Q: What did Anthropic suggest financial analysts do with Claude web search?**

In its March 2025 web search announcement, Anthropic said financial analysts can use Claude with web search to assess three kinds of material: current market data, earnings reports and industry trends. It named two goals for that work, making better investment decisions and informing the assumptions in financial models. The example fits Anthropic's broader claim that web search boosts Claude's accuracy on tasks that benefit from the most recent data. At the March 20, 2025 launch, the feature worked in conversations with Claude 3.7 Sonnet.